Helm and Docker Compose are the two ways to deploy the MCP tunnel stack for Claude Enterprise, the containers that connect private Model Context Protocol (MCP) servers in your network to claude.ai. Helm deploys the stack on Kubernetes. Docker Compose deploys it on a Linux host. Each has its own setup guide, and both guides cover deploying the stack and testing a tool call through the connector.